**Q: Hybrid search sounds nice in theory, but is there an actual example where it beat plain embedding search?**

Claude Academy's "Claude with Amazon Bedrock" course tests it with the query "what happened with INC-2023-Q4-011?". Pure vector search returned unexpected results for that question. The hybrid pipeline, which runs vector search and BM25 keyword search and merges them with Reciprocal Rank Fusion, did significantly better than either method alone.

In the notebook output, the most relevant chunk came first: the cybersecurity incident report in Section 10, Cybersecurity Analysis, with a score of about 0.0325. Related software engineering content followed in Section 2, at about 0.0320. Section 5 scored about 0.0308. With these fused scores, a higher number means a more relevant chunk.